A bakery owner has already explained which numbers she wants at the start of each week. She now expects to type one short request and get them, without going through the same questions again.

That expectation matches the promise of the report-builder skill in Anthropic's Small Business plugin: "describe it once." The skill's gotchas file tells Claude to always read `saved_reports.md` first and run a saved report when the owner names it, instead of asking which metrics and what period. Its good example looks like this:

```
Owner: "Run the Monday report."
Claude: [reads saved_reports.md, finds it, runs it]
        "Monday operating pack — week of Jul 20..."
```

According to the file, asking the same five questions every month breaks the promise, and the owner stops using the skill.